**Decision guide: `auto` or `always_ask` for a tool?**

Claude Managed Agents (beta) lets you assign a permission policy tool by tool. With `auto`, the server evaluates each call and allows it, denies it or asks you. With `always_ask`, each call waits for your approval. `auto` suits most tools, and these questions identify the exceptions.

**Must a person look at the call before it runs?** Then choose `always_ask`. The `auto` policy is no human checkpoint. It pauses only when the server reaches no determination. Calls found safe run at once, nobody reviews them, and their effects may be irreversible. Calls found high-risk are denied.

**Do you forward text from untrusted end users?** Input relayed in `user.message` events is counted as your own intent and can sway the server toward allowing a call. Put `always_ask` on each tool that this end user should not run without review.

**Are you relying on a condition written in a message?** A `user.message` event might permit an action only once some condition holds. A tool result is not intent, and neither is a fetched webpage, an MCP server's response or a message between session threads. Yet the server can read them, and a tool result can serve as evidence that your condition was met. If that result is false, the server may allow the call.

**Applying the answers.** You need not choose one policy for the whole agent. In `client.beta.agents.create(...)` in Python, give both `agent_toolset_20260401` and an `mcp_toolset` (for example, one with `"mcp_server_name": "github"`) this default:

```python
"default_config": {"permission_policy": {"type": "auto"}}
```

Then add the exception to the agent toolset entry:

```python
"configs": [{"name": "bash", "permission_policy": {"type": "always_ask"}}]
```

A `configs` item overrides its toolset's default for the named tool, so bash always waits while the server evaluates the rest.